**Q: Which fields go into a custom tool definition for the Claude Messages API, and where in the request does it belong?**

A user-defined client tool, one that your application runs, is an object in the request's `tools` list with `name`, `description` and `input_schema`. In Python:

```python
tools = [
    {
        "name": "get_weather",
        "description": "Get the current weather for a given location.",
        "input_schema": {
            "type": "object",
            "properties": {
                "location": {
                    "type": "string",
                    "description": "City and state, e.g. San Francisco, CA",
                }
            },
            "required": ["location"],
        },
    }
]
```

Pass it as `tools=tools` to `client.messages.create`. The `input_schema` lays out the arguments, here a required `location` string. The `description` matters as well, since Claude decides when to call a tool from the user's request and that description.